A logistics company's engineer wants an agent that carries a thick briefing of background material and worked examples through a long, multi-step job. Her estimates show the repeated long prompts making it too slow and too expensive.

Anthropic's answer, announced on May 22, 2025 in public beta on the Anthropic API, was extended prompt caching, which keeps a cached prompt for 1 hour instead of the standard 5 minutes, at an additional cost. Anthropic said extended caching lets customers give Claude extensive background knowledge and examples while reducing costs by up to 90% and latency by up to 85% for long prompts. Both figures are upper bounds. According to Anthropic, this makes it practical to build agents that maintain context over extended periods, whether handling multi-step workflows, analyzing complex documents or coordinating with other systems.